`changeViewType()`, `mirrorVideo()` and `isSupportCustomLayout()` are the three control methods that the Zoom plugin's ui-toolkit skill lists for the Zoom Video SDK UI Toolkit, Zoom's prebuilt video interface for the web. `changeViewType()` switches the view mode. `mirrorVideo()` mirrors the self video, meaning the user's own video. `isSupportCustomLayout()` checks device support.